Retrieving a page looks like a read-only action, yet the address being requested can itself deliver data to the destination site. For that reason, page fetches by an agent on Claude Managed Agents (beta) should be evaluated by the server instead of passing unchecked, as they would under the agent toolset's default of `always_allow`. The recommended setting is the `auto` permission policy on the `web_fetch` tool.